When a web app built on the Zoom Video SDK is not working, six checks come first. Confirm the call order `createClient() → init() → join() → getMediaStream()`. Make sure `join()` has finished before `getMediaStream()` is called. Verify a listener exists for `peer-video-state-change`. Replace any deprecated `renderVideo()` call with `attachVideo()`. Check that camera and microphone permission was granted. Finally, confirm browser support. These six items form the Quick Diagnostic Checklist in the Video SDK web troubleshooting guide of the partner-built Zoom plugin, kept in anthropics/knowledge-work-plugins.